**`ccr_agent_slack_binding_deleted` (Compliance API activity)**

`ccr_agent_slack_binding_deleted` is an activity type returned by the Compliance API endpoint `GET /v1/compliance/activities`. It records that a Claude Code agent's assignment to a Slack channel or workspace was removed. The `agent_id` field names the agent that lost the binding, `slack_team_id` names the Slack workspace, and `slack_channel_id` names the channel. When the removed assignment covered the entire workspace, `slack_channel_id` is empty. An excerpt for a single-channel removal:

```json
{
  "type": "ccr_agent_slack_binding_deleted",
  "agent_id": "cagt_01HX...",
  "slack_team_id": "T01ABC...",
  "slack_channel_id": "C01ABC..."
}
```